**Routing a conversation to Claude Opus 4.7**

A router that sends a conversation to Claude Opus 4.7 gets a 400 error if the history includes system-role messages. The fix belongs in the model-selection code and applies to that one request: filter those messages out, and place whatever instructions or tool changes they carried that the model needs in the top-level system prompt and tools. The stored history should keep the originals. Apply the same handling to any Claude model outside the select set that accepts `role: "system"` messages.